Nadia's weekly report on grant listings had run quietly for a month. Then she changed its wording to include a new funding category, and Claude asked again for permission to sign in to the grants database. She had already said yes once.

Her report is a Claude scheduled task running in the cloud browser with a saved login set to "Always allow," the mode that lets Claude sign in without checking each time. (Saved logins are a beta feature, rolling out gradually on Pro, Max, and Ultra plans in the US.) The first approval usually covers later runs, but Claude asks again in certain cases: when she edits the task, edits the login, logs out of all devices, or goes about 45 days without using Claude. Nadia's edit triggered the request, and she can approve it on the web, in Claude for Mac, or in Claude for iOS.